**Provenance reason `client_aborted`**

`client_aborted` is a `provenance.reason` on `content_unavailable` (empty-content) messages in Compliance API local session transcripts, available to Claude Enterprise organizations for sessions on users' machines. It applies to assistant-role turns only. The client closed the connection or canceled the request before the response completed, so the turn's response was not captured. Any partial output that had already streamed to the client is left out of the transcript.